# Rollback guide: returning a conversation to an older Claude model

A team that has upgraded to a model with preserved thinking, such as Claude Opus 5.5 or Claude Fable 5.1, may need to send traffic back to the previous model for a while. Thinking blocks, the reasoning returned on earlier turns, travel forward more easily than backward.

**Rolling back to Claude Opus 4.8, Claude Sonnet 5, Claude Haiku 4.5 or an earlier Opus, Sonnet or Haiku model.** These read only each other's blocks, so reasoning from newer models goes unread. Whatever they write during the rollback remains usable later, because every Claude model reads this group.

**Rolling back to Claude Opus 5.** It reads its own blocks and the group above, and nothing else.

**Rolling back to Claude Fable 5 or Claude Mythos 5.** Their reach covers each other, Claude Mythos Preview, Opus 5 and the same earlier group. Fable 5.1's blocks are outside it. These two are also the only destinations that keep the reasoning on a switch from Mythos Preview.

**An unplanned detour after a refusal.** When a permitted fallback model takes over, it responds without the refusing model's thinking, since no permitted fallback model can read it. On the return to the requested model, Claude reads the thinking from both.

During a rollback, the history stays whole. An unusable block is dropped for that one request, unbilled and without an error, and the API never changes the messages, so the newer model reads its blocks again after rolling forward. A switch loses reasoning permanently only if code removes it. One request-level exception: a model that rejects `role: "system"` messages, such as Claude Opus 4.7, needs them left out of its request while they stay in storage.